**A 400 error after setting a small token budget**

When a Claude Messages API request returns a 400 error after an agentic loop budget of, say, 10,000 tokens was added, the value is under the allowed floor. That floor is 20,000 tokens, and switching between supported models such as Claude Opus 5.6 and Claude Haiku 5.5 doesn't change it. The field to raise is `task_budget.total` in `output_config`, part of the beta task budgets feature that is enabled by the `task-budgets-2026-03-13` header.